Closing or minimizing the window, or hiding the app, does not stop a voice call in Claude Duet for Mac from listening. It continues for as long as an hour while other apps are in use, finishing earlier when no one talks, and it stops if the Mac is locked or put to sleep. Anyone within earshot should be warned beforehand, because their words can end up saved in the chat too. Such a call begins by pressing Control-Command-T or choosing "Talk with Claude."